`apps-embed-sdk` is one of the skills in ONLYOFFICE Developer Tools, a plugin in the Claude marketplace. It covers embedding ONLYOFFICE Apps, the product formerly named DocSpace, into web apps by means of the Embed SDK, whose package is `@onlyoffice/docspace-sdk-js`. The skill is meant for requests such as embedding an ONLYOFFICE Apps file manager, a document editor or a viewer.